Expecting a single string back from the Messages API is a mismatch with how the Anthropic SDKs expose a reply, because the content arrives as a collection of blocks. To output Claude's answer as text, the Claude API quickstart iterates over that collection and reads text only from blocks verified to be text blocks. C# and Go capitalize the collection as `message.Content`, whereas Python and TypeScript spell it `message.content`.

```typescript
for (const block of message.content) {
  if (block.type === "text") {
    console.log(block.text);
  }
}
```

```go
for _, block := range message.Content {
	if textBlock, ok := block.AsAny().(anthropic.TextBlock); ok {
		fmt.Println(textBlock.Text)
	}
}
```